A team building a desktop screenwriting editor wants the Claude login to finish on the writer's own computer, with no server relaying the result.

For Sign in with Claude (beta), the editor handles the start and the callback itself:

1. Create and store `state`, `nonce` and the PKCE code verifier in the app.
2. Open the authorization URL in a browser.
3. Receive the callback in the app.
4. Check there that `state` matches the stored value and that `iss`, after URL decoding, is exactly `https://identity.anthropic.com/users`.

If the editor is a confidential client, it puts the request values in the authorization URL. The alternative, a pushed authorization request, sends them to `auth.claude.com` directly, but for a confidential client it needs the client assertion (a short-lived JWT from an identity provider), which the app doesn't hold.